# How to update the billing address on a Claude Pro, Max, Team or Enterprise plan

Use these steps when the address on your Claude subscription needs to change, for example after your company moves offices. The billing address determines how taxes are calculated on what you buy, so an update has tax consequences.

## Step 1: Identify your plan type

There are two procedures. One covers Pro, Max and self-serve Team plans. The other covers sales-assisted Team plans and Enterprise plans. If you are on a Team plan, establish whether it is self-serve or sales-assisted before continuing.

## Step 2a: Pro, Max and self-serve Team

These plans automatically take their billing address from your payment method's billing address, so the change is made through the payment method.

1. Go to Settings > Billing.
2. Find your current payment method.
3. Click "Update" to the right of it.

## Step 2b: Sales-assisted Team and Enterprise

These plans let you edit the address itself.

1. Go to Settings > Billing > Billing Addresses.
2. Update the address there.

The new address takes effect immediately for future invoices.

## A common mix-up

An administrator of a self-serve Team plan may come across the Billing Addresses instructions and assume that they apply to every Team account. Direct editing there is the route for sales-assisted Team and Enterprise customers. For a self-serve Team plan, as for Pro and Max, the control to use is "Update" beside the payment method.